A help-desk lead named Rafael pulls a Plugin's settings for his hotel group, a Claude Enterprise organization, and gets several entries with the same Plugin ID. He cannot tell which one covers all staff and which covers only the front-desk team.

The `target` field answers that. In the Plugins API's List Plugin Installation Settings response, `target` says whose setting each entry is, and it has two shapes. The Plugin's own organization-wide setting, for every member of the organization, looks like this:

```json
{ "type": "organization" }
```

The setting of one RBAC (role-based access control) Group also carries that group's ID:

```json
{ "type": "rbac_group", "rbac_group_id": "<the RBAC Group's ID>" }
```

Rafael checks `target.type` first. When it is `rbac_group`, he compares `rbac_group_id` with the front-desk group's ID.